**Briefing: how legal-builder-hub validates freshness frontmatter**

**Subject.** The legal-builder-hub plugin in Anthropic's claude-for-legal repository installs legal skills written by the community. Those skills declare how current their bundled references are through freshness fields in `SKILL.md` frontmatter.

**Principle.** The hub reads frontmatter fields as data written by an external publisher, not as instructions. It honors only values that match strict accepted shapes. Any other value is ignored, the hub substitutes `unknown`, and the problem is surfaced as a finding at install.

**Accepted shapes for three of the fields.**

| Field | What it holds | What the hub accepts |
|---|---|---|
| `last_verified` | When the author last confirmed the references | An ISO 8601 date, `YYYY-MM-DD`, such as `2026-04-15`; a future date is treated as `unknown` |
| `freshness_window` | How long that confirmation holds | `N days`, `N months` or `N years`, where N is a positive integer ≤ 120 |
| `verified_against` | Where the author checked | A list of URLs, max 10 entries and max 2,048 characters each |

Each URL in `verified_against` must use `https://` (or `http://`) and have a hostname, with an optional path. The hub strips query strings and fragments before it displays a URL.

**What is rejected at install.** Free-form prose, multi-line strings, directives, role-change language, unusual unicode and encoded content are refused in any freshness field.

**How a rejected value is handled.** The installer writes the raw value to the install log in truncated, quoted form and never interprets it. The field is then treated as missing. An author who types a sentence where a date belongs therefore ends up without a usable `last_verified`.